After moving her veterinary appointment-reminder service from a Hosted on Anthropic deployment to a Hosted on Azure one, a developer changes the deployment name and nothing else. She had placed the new Claude Haiku 5.5 deployment in a brand-new Foundry resource, yet her Python client still points at the old one.

When migrating between hosting options in Claude in Microsoft Foundry, the location of the new deployment decides what changes. Inside the same Foundry resource, the endpoint URL and authentication are unchanged. A new resource requires updating both the endpoint and the credentials. Her client authenticates with Microsoft Entra ID, and its `resource` value must name the new resource:

```python
from anthropic import AnthropicFoundry
from azure.identity import DefaultAzureCredential, get_bearer_token_provider

token_provider = get_bearer_token_provider(
    DefaultAzureCredential(), "https://ai.azure.com/.default"
)

client = AnthropicFoundry(
    resource="new-resource",  # the new resource name
    azure_ad_token_provider=token_provider,
)
```